The `anthropic_beta_deployment` data source in the Anthropic Terraform provider (public beta) exposes what sessions created from a Claude Managed Agents deployment receive. `environment_id` is the ID of the environment where sessions run. `vault_ids` lists the vaults supplying stored credentials. `initial_events` holds the events sent to each session immediately after creation. `resources` lists resources attached to sessions and echoes the input minus write-only credentials. All four are read-only.

```hcl
output "environment_id" {
  value = data.anthropic_beta_deployment.example.environment_id
}
```